# Code review: a `managedMcpServers` draft for Claude Code

`managedMcpServers` is the managed setting (Claude Code v2.1.259 or later) that provides remote MCP servers to every user. An administrator submitted this draft:

```json
{
  "managedMcpServers": {
    "local-search": {
      "type": "http",
      "url": "http://localhost/mcp"
    },
    "records": {
      "type": "http",
      "url": "https://records.example.com/mcp",
      "headers": { "X-Records-Key": "${RECORDS_KEY}" }
    },
    "team.wiki": {
      "type": "sse",
      "url": "https://wiki.example.com/mcp"
    },
    "search": {
      "type": "streamable-http",
      "url": "https://search.example.com/mcp"
    }
  }
}
```

**`local-search`: rejected.** The `url` has to begin with `https://`, and pointing at `localhost` earns no exception.

**`records`: rejected.** No value may hold a `${VAR}` reference. Claude Code performs no environment variable expansion in these entries, so values must be literal. Replacing the header with `headersHelper` would fail as well, because `headersHelper`, `command`, `args` and `env` are all forbidden members. A literal header is readable by anyone who can read the managed settings.

**`team.wiki`: rejected.** `sse` is a valid type, but the dot is not allowed in the name. Server names are limited to letters, numbers, hyphens and underscores, so `team-wiki` passes. Retype anything pasted in, too: a control character or invisible formatting character in any key or value fails the check.

**`search`: accepted.** `streamable-http` is an alias for `http`.

**Result if deployed unchanged.** Claude Code would load `search`, drop the three failing entries, and record notices that `/status` displays. A Claude apps gateway applies the same checks when it boots.

**Reviewer's last remark.** The object form used here is correct. Claude Desktop has a managed setting with the identical name, but its value is an array of differently shaped entries. Claude Code won't load that array and records a notice instead, so neither value should be copied into the other product.